# Handoff Memo: Data Retention Exemption on AWS and Google Cloud (Anthropic Managed)

**To:** the cloud administrator
**Applies to:** Claude Platform on AWS and Claude Models on Google Cloud (Anthropic managed). Amazon Bedrock and Claude Models on Google Cloud (Google managed) have different access routes.

**Where we stand.** Anthropic approved our Enterprise Frontier Safeguards (EFS) application. EFS is in beta, and approval means only that we are eligible. It isn't on, and it won't be until we accept the EFS terms and set up a workspace, following the setup instructions for our platform.

**Your first task.** Have our organization set to internal use or customer use. On these two platforms, the Verification Portal, Anthropic's site for applying to programs, has no prompt that asks how an organization is used. Ask our account team or contact support to set it.

**What internal use brings.** An eligible organization receives the data retention exemption once it's set to internal use. With the exemption, an organization that already has Legacy zero data retention (Legacy ZDR) can use supported Covered Models under Legacy ZDR. Covered Models are the models that require data retention. The exemption won't switch Legacy ZDR on, and it leaves out organizations with HIPAA readiness turned on. When granted through this application, it also doesn't cover Cyber Verification Program requests.

**Your second task.** Confirm the result. From a Legacy ZDR workspace in the internal use organization, send a request to a supported Covered Model. Success shows that the exemption is in place. Without the exemption, the request returns a data retention error. Check the model before you report a problem, because a model that the exemption doesn't support returns that same error.